`AWS_DEFAULT_REGION` is the fallback for the region in SDK clients for Claude in Amazon Bedrock (`bedrock-mantle`). An SDK tries this environment variable only if you neither passed a region when creating the client nor set `AWS_REGION`. The Java SDK is the exception to this fallback rule, and it reads the environment only through `BedrockMantleBackend.fromEnv()`. Passing the region directly looks like this in Python:

```python
from anthropic import AnthropicBedrockMantle

client = AnthropicBedrockMantle(aws_region="us-east-1")
```